**`Type.Value()` and `Type.Raw()` on C# unions**

`Value()` and `Raw()` read a union's `Type` in v13 of the Anthropic C# SDK. On union classes such as `ContentBlock` and `RawMessageStreamEvent`, `Type` was a `JsonElement` in v12 and is now an `ApiEnum<string, T>`, where the enum `T` has one member per variant. Compare `Value()` with a member of that enum. `block.Type.Raw()` returns the string, even one that this SDK version has no enum member for.

```csharp
// v12
if (block.Type.GetString() == "tool_use") { }

// v13
if (block.Type.Value() == ContentBlockType.ToolUse) { }
```